The Holiday 2026 usage promotion, which doubles how far Claude usage goes, bases eligibility on creation dates. On Pro, Max or Ultra, the personal Claude account must have been created before December 21, 2026 at 10am PT, though the subscription itself may start during the offer. On a Team or seat-based Enterprise plan, the organization must predate that moment, and a seat holder may join later. People who subscribe through the App Store or Google Play are included. The offer can take a few minutes to show, and Anthropic may close it to new subscribers early.